**Q: Hi! My manager asked me to read up on how the Claude API caps usage and what these "tiers" are. I know the basics, but is there somewhere official that goes deeper?**

Yes, the Claude Platform Docs are where to read more about Claude API rate limits and usage tiers.

A few basics will help frame that reading. Usage tiers are assigned automatically, with no deposit or purchase moving you up. Your own tier and current limits appear in the Claude Console, which is also where you can request higher limits after you're using at least 50% of the ones you have. Custom limits and committed capacity are matters for Anthropic's sales team. For further information on limits and tiers beyond those points, go to the Claude Platform Docs.